**The four stages of working in Claude Code**

Claude Code is used most effectively through a four-stage workflow: Explore, Plan, Code, and Commit. People who have no such structure mostly go straight to asking Claude for code, and they pay for it with more course-correcting later on.

Each stage has its own job:

| Stage | What it does |
|---|---|
| Explore | Gives Claude the context it needs about the project |
| Plan | Produces a plan of action that Claude uses to measure success |
| Code | Covers the back and forth between you and Claude before you settle on the final outcome |
| Commit | Reviews and pushes the code so that the next feature can begin |

The first two stages can be handled together, and the fastest way to do that is Plan Mode. While this mode is on, Claude Code cannot edit files. It explores instead, reading files and running shell commands to collect the information it needs to decide how to tackle the implementation. Plan Mode is therefore active work, with commands being run and files being read, but editing is off the table.

At the other end of the workflow, the Commit stage includes more than pushing. A subagent code reviewer looks at the work first. A subagent is an agent separate from the main one that carried out the session. After that review, you can ask Claude to generate the commit message, written in your own style. With the code pushed, the cycle begins again at Explore for the next feature.